**Q: A teammate says capping the advisor just chops a long plan off partway, so we'd get the first third and lose the rest. True?**

That picture is incomplete. When you set `max_tokens` on the advisor tool definition in the Claude Messages API (the tool is `advisor_20260301`, in beta), the server does more than cut text at the limit. It also passes the advisor model its remaining-token budget, and the advisor shapes its response to fit within it.

A cut can still happen, since the cap is a hard ceiling. How often depends on how tight you set it. On a hard reasoning benchmark with 40 samples per configuration, Anthropic measured near-zero truncation at 2048 tokens and truncation on around 10 percent of calls at 1024.